A member of a Claude Enterprise organization can finish a Claude Academy course and hold no badge for it, since not every course has one and badges can be deleted or revoked. A learning management system that marks courses as done should therefore ignore the badge for that purpose. On each enrollment (one member's record in one course) from the Admin API, the test is whether `status.type` equals `completed`:

```json
"status": {
  "type": "completed",
  "completed_at": "2026-10-08T18:04:00Z"
}
```